An IT administrator at a logistics firm has turned off nonessential traffic in Claude Code for every developer. Now the developers ask to see the company gateway's models in their `/model` list. Assuming the traffic setting blocks any lookup at startup, the administrator begins drafting a wiki table of model IDs for people to copy by hand.

The table isn't needed. Claude Code's gateway model discovery, which asks an Anthropic Messages gateway for its `/v1/models` list at startup, keeps running with nonessential traffic turned off, because that request goes nowhere except your own gateway.

The administrator can leave the traffic setting alone and set `CLAUDE_CODE_ENABLE_GATEWAY_MODEL_DISCOVERY=1` through managed settings, since discovery is off by default. The usual conditions still hold: `ANTHROPIC_BASE_URL` must point at the gateway rather than `api.anthropic.com`, and no `CLAUDE_CODE_USE_*` provider variable may be set.